**We'd like to try domain claiming in Claude Enterprise for a week and switch it off if people complain. Is that fine?**

No, there's no trial run. Turning on domain claiming in Claude Enterprise is irreversible. Claiming sends everyone who signs in with your domain's email address into your organization, and members who already hold personal Claude accounts on that domain have those accounts deactivated, whichever migration option they pick. Treat it as a one-way step. Before you start, check that the domain is verified, organization creation on it is restricted, single sign-on is enforced and provisioning is live, and tell the affected members what is coming.